The Claude Desktop helper, the `server` process on a Linux or macOS remote machine, is the process that Claude Code runs under in an SSH session. Both the helper and Claude Code can keep running after Desktop disconnects or quits. If Desktop doesn't connect for 30 days, the helper stops and ends every Claude Code process under it. The processes can also end sooner, for example when the user archives a session while Desktop is connected.